**Reference notes: variables and options in Claude Code, versions 0.2.74 to 1.0.1**

These notes cover named controls that Claude Code, Anthropic's terminal coding tool, added, changed or removed around its 1.0.0 release.

**`apiKeyHelper`.** Version 0.2.74 added support for refreshing dynamically generated API keys through this helper. The TTL, or time to live, was 5 minutes. In that release the Task tool also became able to perform writes and run bash commands.

**`BASH_DEFAULT_TIMEOUT_MS` and `BASH_MAX_TIMEOUT_MS`.** Both environment variables were introduced in version 0.2.108. The same release deprecated the wizard interface for MCP (Model Context Protocol) servers in favor of other MCP commands.

**`ANTHROPIC_MODEL` and `ANTHROPIC_SMALL_FAST_MODEL`.** Version 0.2.125 made a breaking change for Bedrock users. When either variable is given a Bedrock ARN (Amazon Resource Name), the value should no longer include an escaped slash, so `/` replaces `%2F`.

**`ANTHROPIC_LOG`.** Setting `ANTHROPIC_LOG=debug` logs all requests. It took the place of `DEBUG=true`, which version 0.2.125 removed.

```bash
# removed in 0.2.125
DEBUG=true

# use instead
ANTHROPIC_LOG=debug
```

**`DISABLE_INTERLEAVED_THINKING`.** Added in version 1.0.1, it gives users the option to opt out of interleaved thinking.

Bedrock appears in two of these releases. Besides the ARN change in 0.2.125, version 1.0.1 improved model references so that they showed names specific to the provider, with Sonnet 3.7 shown for Bedrock and Sonnet 4 shown for Console.